**Set limit** and **Adjust limit** are the Claude Console buttons that configure custom monthly spend limits for Claude Platform on AWS. They sit next to **Monthly spend limit** at `platform.claude.com/spending/spend-limits`, and using them takes the Admin role. For the whole organization, look under **Organization limit**. For one workspace, go to **Workspace limits** and choose the workspace from the dropdown menu first. Amounts are in US dollars at list prices and fall below the usage tier's spend cap. Add at least one email recipient before setting a limit.